A legal operations specialist has linked her team's contract system to Claude and wants to know which triaged NDAs will end up as records there.

The nda-review skill in the commercial-legal plugin of Anthropic's claude-for-legal repository ties this to its three triage results, and the rules apply only if a CLM (contract management system) is connected. For a GREEN NDA, which should need nothing more than a signature, Claude is told to offer to create the CLM record in the standard NDA workflow. For a YELLOW NDA, which needs a lawyer's eyes on one or two specific things, Claude is to offer to create the record with a note attached listing the flagged items. For a RED NDA, the instruction is not to create a record, because the lawyer decides what happens next.